# Questions About the Optional Fields in an Inference Hooks Deny

With Inference hooks, which only Claude Enterprise organizations can use, Anthropic calls the organization's AI security server and receives an allow or deny verdict as JSON. A deny can carry two optional fields with different audiences.

**Which field does the user read?**
The end user sees `deny_reason` when `action` is `deny`. It is a string or null with a limit of 500 characters. On a file frame (the request sent about an uploaded file when file checks are on) it might not reach the user. On an `allow` it is ignored.

**Where does my scanner's ID go?**
Put it in `reference_id`, a string or null of up to 50 characters drawn from `[A-Za-z0-9._:/-]`. Anthropic records it on the denial's `inference_hooks_request_denied` compliance activity, and the end user never sees it. The value should be opaque, such as `scan_01HXPT4R9V`, and hold neither request content nor personal data.

**My reason ran to 800 characters. Was the deny lost?**
No. The text is truncated to the limit and the `action` is honored. A formatting problem in these fields never discards a deny.

**What if my ID contains a space or a `#`?**
Those characters fall outside the allowed set, so the malformed `reference_id` is dropped silently. The request is still denied, but the activity record lacks your identifier.

**Can I add fields of my own?**
Yes. Unknown fields are ignored, so this body is valid:

```json
{
  "action": "deny",
  "deny_reason": "This prompt matches a rule in your organization's policy.",
  "reference_id": "scan_01HXPT4R9V",
  "matched_rule": "rule-17"
}
```

The extra data still has to fit. Anthropic reads no more than 64 KiB of the response body, and that body must be uncompressed.